`"thisServer"` and `"allServers"` are values of `includeContext`, the parameter of the Model Context Protocol (MCP) `sampling/createMessage` request that asks the client to attach MCP server context to the prompt. Both are deprecated as of protocol version 2025-11-25 (SEP-2596) and will be removed no later than the Sampling feature itself (SEP-2577). Servers SHOULD omit the field or use `"none"`, and SHOULD send a deprecated value only if the client declares `ClientCapabilities.sampling.context`.

```json
"includeContext": "none"
```